**Who has to write the instructions for a Claude meeting summary feature to count as non-promptable?**

You, the developer, and only you. Claude Platform classifies offerings as promptable or non-promptable by what end customers can do. A typical meeting recap, where people hold a meeting and receive a summary of it, is non-promptable for "limited instructions." That holds while end customers can't add to your instructions or change them.

The recap becomes promptable if end customers can get open-ended output in any of three ways: tailoring the instructions in their own words, prompting edits to the recap, or opening a chat. A settings field where a user writes their own directions for the summary and gets open-ended output would fall under the first.